**Overnight research job with a cost ceiling: will I need a new session in the morning?**

*I want to leave a Claude Managed Agents session running unattended with a budget. My fear is that hitting the limit terminates it and I have to start again from scratch.*

You won't need a new session. A session created with a budget pauses rather than overspending, and reaching the cap does not terminate it. The session goes idle, and its `stop_reason` (the field that explains why a session stopped) reads `budget_reached`. It waits in that state until you act. In the morning you can raise the budget above the consumed list cost, or remove it with `"budget": null`, and the paused work picks up automatically. Until then, events that start new work, such as `user.message`, are rejected with a 400.